In Adalat AI's WhatsApp helpline for Indian litigants, Claude handles summarization and translation. The nonprofit selected Claude Sonnet 4.5 and Haiku 4.5 after evaluating multiple models. Court orders are often long and written in formal English legal jargon, so Claude condenses them into clear, actionable takeaways and translates these into the language the user chooses. At the time of Anthropic's case study, the available languages were English, Hindi, Kannada and Malayalam.